New files that were thrown away during a branch switch in Code ended up in the Trash from 2026-12-08 onward, where previously they had been deleted. Someone looking for such a file after changing branches on Claude Desktop v18.57950.1 would look in the Trash. The action whose behavior that release changed is called Discard.